Project names at a film production company have grown unwieldy. Staff rename their claude.ai projects to things like "Script notes - CC-4410" so that a developer's script can cut the budget code out of the title, and one typo sends spend to the wrong production.

Claude Enterprise offers a proper place for that code: the project tag. A project tag is a label that an organization puts on a claude.ai project, and it has two parts. The tag key names the kind of label, such as `cost_code`. The value is what a given project carries, such as `CC-4410`.

With tags on the projects, the developer can drop the title parsing. The Usage and Cost Analytics API groups usage and cost by project tag, a beta feature with the beta header `analytics-usage-cost-2026-08-24`. These reports are only for Claude Enterprise organizations.